**If I call `ZoomVideo.createClient()` twice in the Zoom Video SDK for Web, I get two separate clients, right?**

No. According to the API reference in the Zoom plugin for Claude, `VideoClient` is a singleton, and the static method `ZoomVideo.createClient()` creates or returns that one client. A second call hands back the existing instance instead of a new one.

When you want the client gone, call `ZoomVideo.destroyClient()`, which destroys the instance and returns `Promise<void>`, so you can await it. The module also exposes `ZoomVideo.VERSION`, a string holding the SDK version.

```typescript
const client = ZoomVideo.createClient();
console.log(ZoomVideo.VERSION);
await ZoomVideo.destroyClient();
```